**Does zero domains mean everything or nothing?**

Zero entries in a host list could be read either way, and Claude Managed Agents (beta header `managed-agents-2026-04-01`) treats it as ambiguous. The 400 `invalid_request_error` includes `allowed_domains: Empty list of domains is ambiguous. Provide at least one domain or null.` Omitting the field or sending `null` is how to apply no restriction. When a list is supplied for `web_search` or `web_fetch`, it needs between 1 and 64 distinct domains, each from 1 to 255 characters long. These limits hold equally for `allowed_domains` and `blocked_domains`.